**Quick probes in the Zoom plugin's Contact Center runbook**

The Contact Center 5-Minute Preflight Runbook, part of the Zoom plugin in Anthropic's knowledge-work-plugins repository, lists four quick probes for a Zoom Contact Center integration:

- The app context and status APIs return valid values.
- Engagement events fire when the agent switches engagements.
- Chat, video and scheduled callback can each be started and ended once without stale state.
- Web integrations hit no CSP or domain allow-list blocks.